**Worked example: a one-time setup step for a coding agent (Managed Agents, Rust SDK)**

A team wants a coding assistant on `claude-opus-5-6` through Managed Agents, a beta feature of Claude Platform, and writes its setup with the Anthropic Rust SDK. Two resources are needed: a cloud environment and an agent. `client` is an SDK client created beforehand.

```rust
use anthropic::types::beta::agents::{
    AgentCreateParams, BetaManagedAgentsAgentToolset20260401Params,
    BetaManagedAgentsWebFetchToolConfigParams, BetaManagedAgentsWebSearchToolConfigParams,
};
use anthropic::types::beta::environments::{
    BetaCloudConfigParams, BetaLimitedNetworkParams, EnvironmentCreateParams,
};

let network = BetaLimitedNetworkParams::new();
let params = EnvironmentCreateParams::new("my-dev-env")
    .config(BetaCloudConfigParams::new().networking(network));
let environment_id = client.beta().environments().create(params).await?.id;

let toolset = BetaManagedAgentsAgentToolset20260401Params::new()
    .add_config(BetaManagedAgentsWebFetchToolConfigParams::new().enabled(false))
    .add_config(BetaManagedAgentsWebSearchToolConfigParams::new().enabled(false));
let params = AgentCreateParams::builder()
    .name("Coding Assistant")
    .model("claude-opus-5-6")
    .build()
    .system("You are a helpful coding assistant.")
    .add_tool(toolset);
let agent_id = client.beta().agents().create(params).await?.id;
```

The two request types are constructed differently. `EnvironmentCreateParams` takes its name directly in `new("my-dev-env")` and receives the cloud configuration through `.config(...)`. `AgentCreateParams` starts from `builder()`, collects `name` and `model`, and calls `.build()`, after which the system prompt and the tools are added.

In between, the agent toolset is assembled with `BetaManagedAgentsAgentToolset20260401Params::new()`. This job does not need the web, so each web tool is disabled with its own `.add_config(...)` call. Toolset-wide defaults, had the team wanted any, would go in `.default_config(...)`. The call to `.add_tool(toolset)` links the toolset to the agent.

Both create calls end in `.id`. The team saves `environment_id` and `agent_id`, because the agent persists and is addressed by its ID from then on.